Incident-based uptime, the figure calculated from posted incidents, remains available on the Claude status page. Anthropic kept it there when it announced on December 11, 2026 that it was rolling out uptime calculated from the share of successful requests. The same announcement stated that the daily ranges and monthly numbers can be downloaded.